**Lighter or heavier: comparing analytics agent setups**

Anthropic's data team, which runs self-service analytics with Claude, does not present its full stack as the right size for every company. Its June 2026 guidance identifies conditions that point toward less machinery or toward more.

| Factor | Lighter side | Heavier side |
|---|---|---|
| Model shortfalls | Know where models fall short and wait for improvements | Build infrastructure to account for the shortfalls now |
| Business complexity | Little data, few consumers of the output, or a data model likely to stay simple | Those conditions do not hold |
| Audience | Data scientists who can recognize an incorrect answer | People with no familiarity with the underlying data model |

On the first row, the team says waiting has significantly less overhead, and that it often sees companies build significant infrastructure that becomes moot once models improve. It adds that waiting may not fit a company's risk tolerance. On the second, it says some of its processes may be overkill under the lighter conditions. On the third, a system for the expert audience may be more tolerant of errors.

Data access poses a separate choice, between one agent and many scoped ones. The team observes that more context often makes agents significantly more performant, while broad data access cuts against most companies' governance posture. A company's comfort with access controls and internal data privacy settles which design it builds.

For a team beginning from zero, the recommended starting point is small. A handful of canonical datasets, a few dozen offline evals (question and answer pairs for spotting critical gaps) and a thin knowledge skill capture most of the upside, according to the team, which added everything else once those were built.